The `--config` option of `claude plugin install` gained a `<server>.<key>=<value>` form in Claude Code 2.1.285, released September 29, 2026. It sets the own settings of an MCP server that a plugin bundles as an `.mcpb` file, at the moment of installation. The server then starts without anyone having to open `/plugin` → Configure.

```
--config <server>.<key>=<value>
```